**If we turn on single sign-on for our self-hosted Claude Managed Agents server, do the scripts that use the server API key break?**

They keep running. The server API key continues to work after you set up single sign-on, so existing automation doesn't have to switch to identity provider tokens.

Single sign-on adds a second way in. The self-hosted Claude Managed Agents server accepts tokens from your OpenID Connect identity provider and assigns roles by group, so a person's group membership in that provider determines their role on the server. It's an optional feature, and only the self-hosted server has it; hosted Claude Managed Agents doesn't offer it.